A newly promoted engineering director has been told to bring AI into the whole way her company builds software, and she wants a reading assignment that tells her what to do first. Anthropic published one on Claude.com on December 17, 2026: "The path to an AI-native SDLC: where and how to start", by Louis Claxton, Reshmi Krishna and Bernard Park. SDLC stands for software development lifecycle.

The article fits her question because it deals with the beginning of the work. It sets out the prerequisites a team should meet, followed by three steps. First, the organization agrees on targets. Second, it finds its biggest bottleneck. Third, it fixes that bottleneck with one team. The director can check one of her teams against the prerequisites and then take the steps in that order.